A self-hosted sandbox can back a Claude Managed Agents (beta) session that uses async tools, on one condition: the developer updates the sandbox worker first. The other features supported alongside async tools include permission policies, session budgets, subagents, advisors, workflow runs, defined outcomes, MCP servers, web fetch, scheduled deployments and OpenTelemetry spans. Most of these have their own rules in such sessions, such as the rules at a budget's cap or the time limits for MCP calls.